Between two service calls, an HVAC contractor named Dmitri sits in his van with a quarter of an hour to spare. He has one step left in his AI training and has put it off for a week, assuming that he must block out a free evening for it.

The gap in his day is long enough. Dmitri is taking AI Fluency for Small Businesses, a Claude Academy course, and its final quiz is listed as taking 5 minutes. It has 7 questions, and the passing score is 80% or higher. He can open the course quiz at the end of the course and answer the questions before the next appointment. Once he passes, a completion badge is added to his account, where he can view it and share a verifiable link.